**Q: How do I find which genes drive RNA velocity in each cell type after running veloVI?**

Rank them with scVelo. The veloVI reference in the scvi-tools skill of Anthropic's bio-research plugin (GitHub repository anthropics/knowledge-work-plugins) handles driver genes, meaning the genes driving velocity, in two calls. It assumes that `scvelo` is imported as `scv` and that the veloVI velocities are already stored in `adata.layers["veloVI_velocity"]`.

```python
scv.tl.rank_velocity_genes(
    adata,
    vkey="veloVI_velocity",
    groupby="cell_type"
)

df = scv.get_df(adata, "rank_velocity_genes/names")
print(df.head(10))
```

The first call groups cells by `cell_type` and points `vkey` at the veloVI velocity. The second call, `scv.get_df` with the key `"rank_velocity_genes/names"`, retrieves the top genes per cluster into `df`, and the print statement shows its first ten rows.